**GTKmm: how does the Zoom sample make the Join button run code?**

Through the button's clicked signal. In the GTKmm example from the Zoom plugin in Anthropic's knowledge-work-plugins repository, the `MainWindow` constructor takes `signal_clicked()` from `m_joinButton` and connects it to the member function `on_join_clicked`. The `sigc::mem_fun` call pairs the current window object (`*this`) with that member function so it can serve as the handler:

```cpp
m_joinButton->signal_clicked().connect(
    sigc::mem_fun(*this, &MainWindow::on_join_clicked));
```

When the user clicks the Join Session button, `on_join_clicked` runs, and in this example it is the function that initializes the Zoom Video SDK and joins the session.